A junior accountant at a blockchain gaming studio sees that the company bought the same token several times at different prices and later sold part of it. She wants to know which purchase counts as the one sold.

In TRES Finance, the cost basis strategy decides that. Each purchase is a lot, and the tres-cost-basis skill of the TRES Finance plugin for Claude Code has Claude explain the strategies when asked. FIFO, first-in, first-out, sells the earliest acquired lots first. LIFO, last-in, first-out, sells the most recently acquired lots first. AVG uses the weighted average cost across all lots. FIFO_IMPAIRMENT is FIFO with impairment accounting support.

Under FIFO, then, her oldest purchase goes first, and under LIFO her newest. TRES Finance also offers two further strategies, MAX_GAINS and MAX_LOSSES.